**How can I make a Claude Code plugin add fewer tokens to each session?**

*One plugin I maintain, another I just installed from someone else. Is the fix the same for both?*

No, the options depend on your role. For the plugin you maintain, there are two ways to lower the always-on cost, meaning the tokens it adds to every session where it is enabled. You can shorten its skill and agent descriptions, or you can split a large plugin so that users install only the components they need. Be careful with the first: Claude matches requests against a skill's description, so a shorter one can stop the skill from triggering.

For the plugin you only use, your choices are to disable it or uninstall it.